Preparing a profitability table for a company he covers, an equity research analyst wants every percentage to use the same denominator. The 3-statement-model skill's formula reference, found in the model-builder agent plugin of Anthropic's anthropics/financial-services repository, divides each profit figure by Net Revenue, which is Gross Revenue less returns, allowances and discounts:

```
Gross Margin %      = Gross Profit / Net Revenue
EBITDA              = EBIT + D&A  (or = Gross Profit - OpEx)
EBITDA Margin %     = EBITDA / Net Revenue
EBIT Margin %       = EBIT / Net Revenue
Net Income Margin % = Net Income / Net Revenue
```

EBITDA itself has two routes: add depreciation and amortization (D&A) to EBIT, or subtract operating expenses (OpEx) from Gross Profit. With Net Revenue of 400, EBIT of 60 and D&A of 20, EBITDA is 80, the EBITDA margin is 20% and the EBIT margin is 15%. The reference keeps Gross Revenue out because it overstates true top-line performance.